**For computer actions I skip after a failure, can I just return "skipped"? I'd like one shared message for the browser tool too.**

Use the prescribed wording instead, and keep the two tools separate. When an action fails partway through a batch (several `tool_use` blocks in one response) from Claude's `computer_toolset_20260801` toolset, each later action you don't run must be answered with this exact text:

```json
{
  "type": "tool_result",
  "tool_use_id": "toolu_01Xf5W1sD8Q9aBcJ7kLmN2pQ",
  "toolset_name": "computer",
  "is_error": true,
  "content": "Not executed: an earlier computer action in this turn failed."
}
```

Only `tool_use_id` changes from one skipped block to the next. The browser use tool has a halt text of its own, so a single shared string won't serve both. The action that actually failed is handled differently: it gets your own description of the problem.